Self-hosted environments in Claude Managed Agents (beta), those with `type: "self_hosted"`, restrict which resources their sessions can take. The only accepted resource type is `memory_store`, and it is attached when the session is created. Both `file` and `github_repository` resources are rejected there, so the AddResource endpoint, `POST /v1/sessions/{session_id}/resources`, cannot be used to attach either one to such a session.